Claude Tag's October 14, 2026 release added handling for voice clips in Slack. Claude reads Slack's transcript of a voice clip, on the condition that Slack has a transcript for it. Anthropic listed this as one of two additional changes in the changelog entry announcing beta support for Slack Connect channels, the Slack channels shared with another organization.